**Q: Which graphics backends can the Zoom Meeting SDK for Windows render video with, and where do I pick one?**

Set `InitParam.renderOpts.videoRenderMode` to a value of the `ZoomSDKVideoRenderMode` enum, shown here as the Zoom plugin for Claude documents it:

```cpp
enum ZoomSDKVideoRenderMode {
    ZoomSDKVideoRenderMode_None = 0,       // Auto (default)
    ZoomSDKVideoRenderMode_Auto,
    ZoomSDKVideoRenderMode_D3D11EnableFLIP, // D3D11 with DXGI flip model (best)
    ZoomSDKVideoRenderMode_D3D11,           // D3D11 standard
    ZoomSDKVideoRenderMode_D3D9,            // D3D9 fallback
    ZoomSDKVideoRenderMode_GDI,             // GDI software fallback (VMs)
};
```

`ZoomSDKVideoRenderMode_None` has the value 0, means auto and is the default; `ZoomSDKVideoRenderMode_Auto` also exists. The best option is `ZoomSDKVideoRenderMode_D3D11EnableFLIP`, which is D3D11 with the DXGI flip model. `ZoomSDKVideoRenderMode_D3D11` is standard D3D11, `ZoomSDKVideoRenderMode_D3D9` is a fallback, and `ZoomSDKVideoRenderMode_GDI` is the software fallback for VMs.